**The `thread` parameter of `toolRunner()`**

`thread` is an optional parameter of the beta `toolRunner()` method in the Anthropic TypeScript SDK, and its type is `thread?: false`. Left out, the tool runner keeps its conversation in a message thread, which is the default. Set to `false`, it makes the runner send the whole history with every request. In this example, `weatherTool` is a previously defined tool.

```ts
const runner = anthropic.beta.messages.toolRunner({
  model: 'claude-sonnet-5-6',
  max_tokens: 1000,
  messages: [{ role: 'user', content: 'What is the weather in San Francisco?' }],
  tools: [weatherTool],
  thread: false,
});
```